**Switching to a smaller-context model in Claude Code**

Model switching was improved in Claude Code 2.1.301 (October 15, 2026) for the case where the new model has a smaller context window than the current one. If the conversation is too long for the new model, the previous model summarizes it first. The summarizing step applies to conversations that exceed what the new model can hold.